**`addUserMessageOfContentBlockParams` and related v3 names (Claude API, Java)**

`addUserMessageOfContentBlockParams` adds a user message from a list of content blocks in Java SDK v3 (API version `2026-10-21`). Its counterparts are `addAssistantMessageOfContentBlockParams` and `addSystemMessageOfBlocks`. All three appear on the builders of `MessageCreateParams`, `StructuredMessageCreateParams`, `MessageCountTokensParams`, and `BatchCreateParams.Request.Params`. They replace v2 methods ending in `OfBlockParams`, or `OfBetaContentBlockParams` in beta. The content class has a parallel rename: in `ofBlockParams`, `blockParams()`, `isBlockParams()`, `asBlockParams()`, and the visitor's `visitBlockParams`, the part `BlockParams` (`BetaContentBlockParams` in beta) becomes `ContentBlockParams`.